**Finding out that a community skill already covers your task**

A lawyer about to build a tool for a task may not know that someone in the community has already built it. Anthropic's claude-for-legal repository on GitHub addresses this with a skill that checks what the user's other plugins have recently been doing and points out a related community skill in a single short, unobtrusive mention. The suggestion takes the form "You've been doing X — community has a skill for Y that's related." That skill is `/related-skills-surfacer`, part of the legal-builder-hub plugin.